The founder of a language-tutoring service is preparing to charge students monthly, with a discount for early sign-ups. She wants to know whether Claude could help set up the pieces in her payment account: the thing being sold, its price, the students, the recurring plan and the discount.

The Airwallex plugin for Claude, listed in the Claude marketplace, names seven tools for creating billing objects:

```
create_billing_coupon
create_billing_customer
create_billing_invoice
create_billing_meter
create_billing_price
create_billing_product
create_billing_subscription
```

By their names, these map to coupons, customers, invoices, meters, prices, products and subscriptions. For her plan, the product, price, customer, subscription and coupon tools line up with the pieces she listed. The same Airwallex listing describes the plugin as a way to act across an Airwallex account in plain language.